Answering how Claude is used once, during the application, doesn't finish the matter for a company going through a vendor's link. Anthropic's Verification Portal can raise it for a cloud account being linked, and it returns for every organization when the approved company sets up Enterprise Frontier Safeguards, the beta program known as EFS. Both answers are hard to reverse. Revising the cloud account's answer may need a support request, and during setup the company has no way to take back **Customer use** on its own. The question in both places is internal use versus customer use.